**Decision guide: where skills, MCP servers and agent limits are set (Claude Agent SDK for Python)**

The Claude Agent SDK for Python has settings for the main session, settings for an individual agent definition, and runtime controls.

**Skills for the main session.** Choose the `skills` parameter on `ClaudeAgentOptions`, added in version 0.1.62. It removed the need to set up `allowed_tools` and `setting_sources` by hand. Pass `"all"` for every discovered skill, a list for named skills, or an empty list to suppress them:

```python
ClaudeAgentOptions(skills=[])
```

Version 0.2.129 later made names containing wildcards, such as `"*"` or `"plugin:*"`, raise `ValueError` at connect time.

**Skills, memory or MCP servers for one agent.** Choose `AgentDefinition`, which gained `skills`, `memory` and `mcpServers` in 0.1.49.

**Tool restrictions, a turn limit or an opening prompt for one agent.** These also belong on `AgentDefinition`: version 0.1.51 added `disallowedTools`, `maxTurns` and `initialPrompt`. Note the camelCase spelling of these fields.

**MCP servers that change at runtime.** Choose `add_mcp_server()` and `remove_mcp_server()`. They came in 0.1.46 together with a typed `McpServerStatus`.

**Decisions that depend on which agent is acting.** In a tool-lifecycle hook, read `agent_id` and `agent_type`, which 0.1.46 added to `PreToolUseHookInput`, `PostToolUseHookInput` and `PostToolUseFailureHookInput`. In permission handling, read `agent_id` and `tool_use_id` from `ToolPermissionContext`, where 0.1.52 exposed them so that parallel permission requests could be distinguished.